`inferenceGatewayBaseUrl`, the gateway address in third-party (3P) deployments of Claude Desktop, joined the one-time bootstrap consent prompt in v1.28929.0 (2026-08-11). When a bootstrap server, which serves configuration to the app, delivers the address and device management did not set the bootstrap URL, each user is asked once at launch and again if the address changes. The app does not connect to the gateway until the user chooses Allow. Existing installs prompted on their first start of that version. Setting `trustBootstrapDelivery` to `true` in the device-management profile or local configuration file accepts the address for everyone in advance.